**Knowing when a turn's output files have been copied**

A client that wants to download an agent's results from a self-hosted Claude Managed Agents server needs a signal that copying is complete, since an idle session may still have outputs waiting to be stored. The server provides that signal as a file event. Such events may change while they're in preview, and requests for them must carry `self-hosted-files-2026-12-09` in the `anthropic-beta` header. The event marking the end of a turn's output copy is named `session.files_synced`.